# Worked Example: From a Fixed API Key to Auto-Connect in Claude

A developer runs a remote MCP (Model Context Protocol) server that reports warehouse stock levels. The server has no OAuth and checks one fixed API key on each request.

**First customer.** A shop owner on the Pro plan wants to add the server to Claude by URL as a custom connector. The developer does not have to build OAuth for this customer. A server that relies on a fixed credential, such as an API key or token, uses request header authentication, identified as `static_headers`. The owner enters the key once while adding the connector, and Claude includes it in a request header on every call.

The plan is no obstacle. Free, Pro, Max, Ultra, Team, and Enterprise plans all offer `static_headers`, so a second customer on the Free plan could connect the same way.

**Checking the setup.** Before sharing the URL, the developer adds the server to Claude as a custom connector and exercises the auth flow, which is the way to test a connector.

**A later request.** Some time afterward the server has moved to OAuth with per-user accounts, and a large customer asks that its staff be connected without clicking through a consent screen. The feature for this is Enterprise Managed Auth, which supports auto-connect. The developer's authorization server accepts an identity assertion, signed by the customer's identity provider or by Claude, and that assertion replaces the interactive OAuth consent step.